The chat window that Ingrid built for her bookkeeping app shows odd gaps. She expected one message for each reply from Claude, yet a single reply sometimes arrives as a sentence followed by two more messages that have no text to display.

This is how the Claude Agent SDK reports the evaluate step of its agent loop, in both TypeScript and Python. When Claude evaluates the current state, it may respond with text, request one or more tool calls, or do both. The SDK yields one `AssistantMessage` for each content block, where a block is a single piece of the response such as text or a tool call request. A sentence plus two tool calls therefore produces three `AssistantMessage` objects. Ingrid should check which kind of block each message carries, and she can group them because messages from one response share a message ID.